# Margin notes on a draft cost proposal

A consultant drafted a proposal for three projects on Claude Platform. Four of its sentences came back with corrections.

> "The literature assistant uses web fetch, which is free, so documents need no limit."

Web fetch on the Claude API has no extra fee, but fetched content is billed as standard tokens. A single 500 kB research paper in PDF form comes to about 125,000 of them. Set `max_content_tokens` to a ceiling that matches the use case and the budget.

> "The desktop agent declares `computer_toolset_20260801`, which adds 735 tokens plus under 500 of system prompt."

Those are the numbers for `computer_20251124` and `computer_20250124`: 466–499 tokens of system prompt overhead, and about 735 input tokens per tool definition as measured with `computer_20250124`. They don't describe the toolset, which adds about 4,500 tokens with default members. The draft also omits screenshots and zoom images, billed as image input, and the tool execution results returned to Claude.

> "The support agent runs as Claude Managed Agents on Amazon Bedrock, priced from Anthropic's token table."

There are two problems here. Managed Agents is billed on session runtime as well as tokens, so a token table alone is incomplete. More importantly, AWS does the billing on Bedrock, where Anthropic's published Managed Agents rates don't apply.

> "If the client later self-hosts the agent, we will reuse the same rates."

Leave that figure blank for now. Pricing for self-hosted Claude Managed Agents has to be requested from the client's Anthropic account team.